# Why Price Order Predicts Little Else in the Current Claude Lineup

Sorting the current Claude models by base price gives a simple ladder. Claude Fable 5.2 sits at the top, at $8 per million input tokens and $40 per million output tokens. Claude Opus 5.6 follows at $4 and $20, then Claude Sonnet 5.6 at $2 and $10. Claude Haiku 5.5 starts from $0.10 and $0.50. Other properties do not line up with that order.

Capacity is flat. The cheapest and the most expensive model both offer a 1M-token context window and 128K tokens of output on the synchronous Messages API, and so do the two between them.

Knowledge does not rise with cost. Fable 5.2 has a June 2026 reliable knowledge cutoff, the same as Haiku 5.5, while Sonnet 5.6, at a quarter of Fable's price, is reliable through October 2026.

Thinking is adaptive throughout, meaning that the model decides how much to think, steered by the effort parameter. It is always on for Fable 5.2, Opus 5.6 and Sonnet 5.6, and Haiku 5.5 is marked adaptive without that qualifier. Effort on the Claude API defaults to `high` for Fable 5.2 and to `medium` for the other three.

Very long batch output favors the bottom rung. With the `output-300k-2026-03-24` beta header, the Message Batches API supports up to 300k output tokens on Haiku 5.5, the only one of the four on the supported list. The remaining supported models are Claude Opus 5.5, Opus 5, Opus 4.8, Opus 4.7 and Opus 4.6, plus Claude Sonnet 5.5, Sonnet 5 and Sonnet 4.6. The deprecated Claude Opus 4.5 is not included.